**Subdirectory memory files that Claude Code can't load**

As Claude works with files in a subdirectory, that subdirectory's own memory file may turn out not to be loadable. Claude Code reports this in the conversation while the turn is running. Should more files be withheld than the report lists by name, it closes with a tally of the unnamed ones, such as `and 3 more instruction files not loaded`. The report uses the same lines as the interactive-session notice for other withheld memory files, `Instruction file not loaded`, with a reason in parentheses.